"Must we upgrade first?" asks the lead developer of a wedding-planning marketplace. Her vendor-review service has used `claude-opus-4-7` for a while, and she now wants each review returned as labeled JSON in place of a paragraph.

An upgrade isn't required for this. Structured outputs, a stable Claude Platform feature that makes Claude's response follow a JSON schema sent with the request, support `claude-opus-4-7` along with six other Claude Opus models. The seven IDs are:

- `claude-opus-4-5-20251101`
- `claude-opus-4-6`
- `claude-opus-4-7`
- `claude-opus-4-8`
- `claude-opus-5`
- `claude-opus-5-5`
- `claude-opus-5-6`

Using the Python SDK, she keeps `model="claude-opus-4-7"` in a call to `client.messages.parse()`, passes a Pydantic class as `output_format`, and reads the labels from `response.parsed_output`. Should the team move later to another Opus model on that list, the feature is supported there too.